**Our company is on Claude Enterprise. Can we manage plugins from our own scripts yet, or is that still in testing?**

You can, provided your organization qualifies. Anthropic announced that the Plugins API is now generally available. It lets Claude Enterprise admins manage their organization's plugins from their own tools and release pipelines. Note the condition on access: Anthropic says the Plugins API is available to eligible Claude Enterprise organizations, so being on Claude Enterprise is necessary, and the organization must also be an eligible one. The release was listed in the Claude changelog under the department "IT and admins", which matches its intended users, the people who administer plugins for an organization's members.